**On-call runbook: `Schema is too complex for compilation.`**

*Applies to:* structured outputs requests (JSON output schemas and tools with `strict: true`) on Claude Mythos Preview and Claude models numbered 5.5 or lower. The API compiles each schema into a grammar, and this message comes from that step.

**Step 1. Count optional parameters.** Gather every strict tool schema and JSON output schema in the failing request, then count each parameter missing from `required`. The ceiling is 24 for the whole request. Modest tools add up: four strict tools carrying six optional parameters each are already at 24.

**Step 2. Count union types.** Tally parameters that use `anyOf` or a type array such as `"type": ["string", "null"]`. The ceiling is 16 across all strict schemas. These deserve the closest look, since their compilation cost is exponential.

**Step 3. Move parameters into `required`.** This is the fix both for the error and for reaching the 24-parameter limit. Every optional parameter roughly doubles a portion of the grammar's state space. Where a parameter always has a reasonable default, such as a page size, require it and have Claude write the default explicitly.

**Step 4. Use `null` sparingly.** For values the input might lack, requiring the property and allowing `null` prevents Claude from dropping it on these models. Each such property adds one to the count from step 2, so converting many optional fields can trade one limit for the other. Recount after the edit.

**Step 5. If both counts are in range,** remember that additional internal limits apply alongside these two, and keep simplifying the schema.